**Microsoft 365 Teams tools in Claude Desktop**

Microsoft 365 Teams tools were added for third-party (3P) deployments in Claude Desktop v1.24012.0 on 2026-07-21. They covered three actions: sending to a chat, channel or thread, creating a chat, and @mentioning people. That release also improved the Outlook side of Microsoft 365 by adding formatted-body support for reply drafts.